Yesterday afternoon, Dmitri switched his Claude Console organization to require API keys at sign-in. This morning a backend developer mentions that her Claude Code session still works and that she never created a key. Dmitri wonders whether the change took effect.

This is expected after turning off **Allow signing in to apps without an API key**. Most existing keyless sign-ins end within eight hours, but some last longer.

Dmitri can move her over without waiting. She logs out first, and the command depends on how the sign-in was made: `/logout` at the Claude Code prompt, or this one if `ant auth login` created it:

```bash
ant auth logout
```

Then she runs `/login` in Claude Code and chooses **Create an API key**.